Looking over a year of vendor payments, the manager of a small print shop cannot tell whether the courier company belongs on the same tax-form list as her freelance designers. The worked example for tax year 2024 in the tax-season-organizer skill, part of Anthropic's Small Business plugin, draws the line on amount and on type of payment.

It treats a Form 1099-NEC as required for contractors paid USD 600 or more for services; its summary line reads "Require 1099-NEC (≥USD 600 for services): 5." A sample copywriter paid USD 9,600 is marked required. FedEx, paid USD 320, is marked not required for two stated reasons: the amount is below the threshold, and the note reads "goods/shipping — exempt." These are the example's rules for 2024, and its output is labeled for accountant review and as not tax advice.